**If MCP's SEP-1319 needs no changes from working clients and servers, who actually notices it?**

Mainly the developers who read the Model Context Protocol specification, along with tools that parse it. SEP-1319, created on 2025-08-08, reorganizes how the specification is written, so existing compliant implementations carry on as they are while readers meet a different layout.

With the old inline style, a developer had to mentally parse the JSON-RPC transport structure just to understand the data being exchanged. After the refactoring, a payload such as `CallToolRequestParams` stands as its own named definition, and the JSON-RPC wrapper `CallToolRequest` simply points to it. SEP-1319 has Final status and is preserved as a historical record; the current MCP specification holds the authoritative requirements.